`IZoomVideoSDKDelegate` is the callback interface of the Zoom Video SDK for Windows, declaring event methods such as `onSessionJoin()` and `onSessionLeave()`. A delegate is attached to the main `IZoomVideoSDK` interface with `addListener` and detached with `removeListener`. Each method takes an `IZoomVideoSDKDelegate*` named `listener`, and neither returns a value. The declarations below follow the Zoom plugin's Windows API reference in anthropics/knowledge-work-plugins.

```cpp
// Listeners
virtual void addListener(IZoomVideoSDKDelegate* listener) = 0;
virtual void removeListener(IZoomVideoSDKDelegate* listener) = 0;
```